**A daily check found a new high-risk session, so a risk detection email should have gone out. Nothing arrived. Self-hosted Managed Agents. How do I debug it? Also, the earlier emails had no console link.**

For the missing message, start by sending a test email. Then search the server log for two strings:

```text
risk detection email
refused some addresses
```

It's also worth confirming that the email really was due, since a check that fails or reaches the daily spend limit sends none.

The missing link has a separate fix. Set `console.url` in the server's settings and apply the change. Use an `https` address with only the scheme, host, and port.